**Questions and answers: Claude Code, caching, and system messages with Claude Opus 5.6**

*Can Claude Code update my application's prompts for Claude Opus 5.6?*

Yes. Use the `/claude-api` command in Claude Code, name the model, point to the prompting guide, and restrict the edits to behavior you confirm:

```text
/claude-api update my prompts for claude-opus-5-6 using https://platform.claude.com/docs/en/build-with-claude/prompt-engineering/prompting-claude-opus-5-6. Only fix behavior that I confirm.
```

*Should I add the Opus 5.6 prompt snippets to Claude Code too?*

There is no need. Claude Code constructs its own requests and prompts. The patterns exist for software that talks to the Claude API directly.

*My agent runs long tests, and the prompt cache has expired by the time they finish. What helps?*

Switch to the 1-hour prompt cache. That is the pattern for Claude Opus 5.6 agents whose cache lapses during long commands or tests.

*I insert a system message right after tool results, and the model acts as if it weren't there. What should I try?*

Open that system message with an introductory line. This is the fix when Claude Opus 5.6 ignores a system message that follows tool results.

*Could I rewrite the system prompt mid-conversation to avoid that?*

Avoid it. An edit to the system prompt of an ongoing Claude Opus 5.6 conversation can fail the prefix check and return a 400 error. Save system prompt changes for new conversations, and send added instructions to an existing conversation as a new message.